**Snapshot `526201bb` of the Server Card extension**

Snapshot `526201bb` of the `modelcontextprotocol/experimental-ext-server-card` repository captures the contract that was considered during review of SEP-2127, the Model Context Protocol (MCP) proposal for Server Cards created 2026-01-21 and now Final. It is a historical record, and implementers should follow the current, versioned extension specification instead. SEP-2133 allows extension maintainers to evolve that specification independently as long as backward compatibility is preserved, and a breaking change requires a new extension identifier.